**Q: `claude doctor` vs `/doctor`: same thing?**

No. These two Claude Code tools run in different places and do different jobs. `claude doctor` is a command you run from your shell, and it gives a read-only diagnostic of your installation:

```bash
claude doctor
```

`/doctor` is a checkup you run inside Claude Code, and it both finds and fixes setup problems. It also flags oversized memory files and unused extensions. Before v2.1.205, `/doctor` opened a diagnostics screen that flagged oversized memory files and subagent definitions. Either one is a sensible step when you hit an unlisted error or a suggested fix doesn't help. Pick the shell command when you only want a report.